**Does disabling an endpoint free up room?**

Turning a webhook endpoint off doesn't make space for another one on the Claude API. An organization with 30 enabled endpoints and 2 disabled ones has used its whole allowance, because the count includes both states. The cap is 32 per organization, and it applies to organization webhook endpoints, the beta feature for receiving events such as `external_storage.failed`.